# Questions and Answers: Does a Zoom Endpoint's Name Predict Its Scope?

The answers below draw on the granular OAuth scopes reference in the partner-built Zoom plugin for Claude, part of Anthropic's knowledge-work-plugins repository. A granular scope names a product, an action and a resource.

**Where is the match close?**
It is close for Zoom Rooms under Zoom Phone. Adding a room is `phone:write:room`, getting one under a Zoom Phone license is `phone:read:room`, updating it is `phone:update:room`, and removing it from a Zoom Phone account is `phone:delete:room`. These four are listed only with an `:admin` or `:master` suffix.

**How are Zoom Revenue Accelerator conversations named?**
Listing uses `zra:read:list_conversations`. Getting information about a conversation uses the plural `zra:read:conversations`, and deleting one by ID uses `zra:delete:conversations`. Updating the host ID uses `zra:update:conversation_host`. Each also has an `:admin` form.

**Which scope covers conversation interactions?**
The word "interactions" does not appear in it. "Get conversation interactions" maps to `zra:read:conversation_participants`. Its neighbours are more literal: content analysis maps to `zra:read:conversation_analysis` and scorecards to `zra:read:conversation_scorecards`. All three have `:admin` forms.

**Is adding a comment a write scope?**
Only the version marked [Deprecated] is. That version of "Add new comments to the conversation" lists `zra:write:conversation_comment`, whereas the current version lists `zra:read:list_conversation_comments`, each with an `:admin` form too. The case stands out because most Revenue Accelerator Accounts and Conversations endpoints are listed in both deprecated and current versions, usually with identical scopes.